**When the answer comes back empty**

An engineer at a logistics firm has Claude read scanned shipping forms with a crop-and-magnify tool. On a few difficult forms her function returns an empty string, and the log ends with yet another zoom request.

The usual cause is the iteration budget: the Python SDK's beta `tool_runner` stops after `max_iterations`, sometimes mid-zoom, before any text answer exists. The Claude Cookbook zoom-tool recipe handles this by giving the model one plain turn with no tools. It appends a user message to `transcript`, the conversation read from the runner, and makes a single call:

```python
transcript.append(
    {
        "role": "user",
        "content": (
            "You have used your zoom budget. Answer the original question now, "
            "based on everything you have seen."
        ),
    }
)
wrap_up = client.beta.messages.create(model=model, max_tokens=8192, messages=transcript)
```

When the budget ran out, the runner has already recorded the final assistant message and its tool results, so she must not append that message a second time.